**`drop_block_probe.py` against `/v1/messages` is a paid run**

`drop_block_probe.py`, the Python script that resends captured conversations to test preserved thinking (thinking blocks bound to their conversation, on models such as Claude Mythos 5.2), incurs charges when it targets the Claude API's `/v1/messages` endpoint. Each replayed request is billed. The expected cost is the number of requests multiplied by their input size, priced at current rates, which should be fetched rather than recalled from memory. Two flags, `--max-requests` and `--max-conversations`, cap how much a first run sends. The whole measurement budget should be approved once, before the first run.